**Header removed from the code, still visible in the traffic**

A ticket-resale marketplace has a Python worker, a TypeScript web backend and a Ruby admin panel, all handling venue maps through the Claude Files API. The team deleted every mention of `files-api-2025-04-14`, the old Files beta header, yet the Ruby panel still sends it.

In these three Anthropic SDKs, the stable namespace is `client.files`, the beta namespace is `client.beta.files`, and betas go in `betas`. Older releases send the header from `client.beta.files` even when no beta names are passed. It stopped in these releases:

| SDK | Release |
| --- | --- |
| Python | 1.2.0 |
| TypeScript | 0.122.0 |
| Ruby | 1.67.0 |

The panel calls the beta namespace on a Ruby release before 1.67.0. Switching its calls to `client.files`, or upgrading to 1.67.0 or later, ends the header. The migration is optional, since requests that send it keep working.